While planning an assistant for an online shop, a product manager sketches two boxes on a whiteboard: first check whether the order qualifies, then open the return. He wonders whether the first box is needed.

One design without it appears in the support desk example of Anthropic's GitHub repository anthropics/single-agent-loop-kit, built around the made-up company Tamberwick Home. Its `returns` skill, an instruction file for the agent, says to start a return with the `start_return` tool. That tool applies the return policy itself and refuses when an order does not qualify. The skill states the consequence directly: "there is no separate eligibility step."

In this example his two boxes become one. The agent calls `start_return`, and either the return is opened or the tool refuses because the order does not qualify.